**Which Claude Code policy channel ranks higher**

When organization policy for Claude Code can be delivered in several ways, the ranking runs as follows from the bottom up. The Windows-only HKCU user registry comes last. Above it sits the `managed-settings.json` file, usable on all platforms. Higher still is OS-level policy: a plist on macOS or the HKLM registry on Windows. At the top, on every platform, are server-managed settings. Claude Code checks these four managed settings sources starting from the highest priority.